A developer working for a sneaker store is asked to make the support setup react when things happen, for example when a visitor asks to talk to a person or when a chat is handed to an agent.

The chatway-real-time-events skill in the Shopify Customer Support by Chatway plugin addresses this need. According to the Claude marketplace listing, it subscribes to Chatway MCP Events and handles incoming event callbacks. The examples that the listing gives are new conversations, visitor messages, assignments, resolutions and human handoff requests. The developer's two cases map onto that list: a visitor asking for a person is a human handoff request, and a chat given to an agent is an assignment. The plugin's Chatway connector connects to mcp.chatway.app.